**Before building a training report from Claude Academy**

Suppose a learning team at a Claude Enterprise organization wants course sign-ups pulled into a weekly report. Its script can't reuse a Developer API key or a Console Admin API key, because those key types are rejected for this data. The team creates an Enterprise Admin API key in claude.ai, inside the organization it is reporting on, gives it the `read:academy` scope, and keeps it active. With that key, the script reads the sign-ups from the Admin API at `GET /v1/organizations/academy/enrollments`.